**`client_id` in identity provider-issued assertions**

The `client_id` claim of an Enterprise Managed Auth identity assertion (a signed JWT, for Claude connectors on Team and Enterprise plans) is set by the customer's identity provider when that provider issues the assertion. It has to match the client ID that Claude presents to the connector's authorization server, so the developer should state that client ID in the setup documentation for administrators. Adding or removing `private_key_jwt` can change the client ID. Identity provider-issued sign-ins can then stop until administrators update the value, which is why they should hear about the change beforehand.